# Following dynamic workflow runs in Claude Managed Agents

Claude Managed Agents (beta; the SDK sets the `managed-agents-2026-04-01` header on `client.beta.sessions.*` calls) lets an agent start dynamic workflow runs, which handle work with many pieces inside one multiagent session. The client watches these runs through the session's event stream, and three habits keep that watch accurate.

The first is ordering. The client opens the stream with `client.beta.sessions.events.stream(session.id)` and sends the task afterwards, as a `user.message` event. In the Python SDK the stream is a context manager that is iterated synchronously, so the send call sits inside the `with` block, ahead of the `for` loop.

The second habit is bookkeeping. A run counts as open from its `workflow_run.created` event until its `workflow_run.status_ended` event, so a set of run IDs holds all the necessary state. A `workflow_run.error` event does not end a run, and the set is left alone when one arrives.

The third is reading the ending event. `workflow_run.status_ended` identifies the run in `event.workflow_run_id` and reports how it ended in `event.result.type`.

```python
open_runs: set[str] = set()
with client.beta.sessions.events.stream(session.id) as stream:
    client.beta.sessions.events.send(
        session.id,
        events=[{"type": "user.message", "content": [{"type": "text", "text": task}]}],
    )
    for event in stream:
        match event.type:
            case "workflow_run.created":
                open_runs.add(event.workflow_run_id)
            case "workflow_run.status_ended":
                open_runs.discard(event.workflow_run_id)
                print(f"Run {event.workflow_run_id} ended: {event.result.type}")
```

Here `task` is the text of the request. This excerpt covers tracking only. A complete loop adds cases for custom tool calls, `session.status_idle` and `session.status_terminated`.